Repeating the word "Agent" inside a menu named "Agents" is something a partner can skip. Under the branding guidelines for Claude Managed Agents, a beta feature, an entry in a menu carrying that label may be just one word. If the menu has some other title, the stated condition is not met, and "Claude Agent" is an allowed label to use. Inside the "Agents" menu, the permitted short form is "Claude".